Mateo has five departments, three applications, and a blank plan for which teams Claude may connect to what. He would like a worked example before filling in his Claude Enterprise settings.

Claude Academy's example company, Pluto, offers one for connectors, the links that give Claude access to other applications. Pluto added its drive and wiki for every group, read-only. It added the ticket tracker read-write for Engineering, whose workflow files tickets all day, and the risk owner signed off on that write grant. Payments-eng, a group kept separate from Engineering, stayed read-only, and a connector whose data sits outside its remit was left off that group entirely. Mateo can follow the same shape: broad read-only access to shared knowledge, write access for a group whose work needs it and with sign-off, and narrower scoping where a team takes a tighter posture.